A night-shift supervisor leaves a rejection for the day team that says the hole tolerance is "on the drawing somewhere." The engineer who picks it up has to hunt through the whole package again. The ncr-writeup skill in Anthropic's Claude for Manufacturing plugin names this exact failure: a citation missing its locator, the precise place within the document, is not usable, because it sends the next person back to redo the work.

Under the skill, a requirement citation in a nonconformance report (NCR) has four parts: the document, the locator inside it, the characteristic, and the stated value. For the supervisor's hole, that means naming the drawing, the page, view or datum and the feature, the characteristic being checked, and the value the drawing states for it.